Validation of `injection_location` on a Claude Managed Agents environment-variable vault credential enforces two rules, on create and on update alike. First, at least one of `header` and `body` must remain enabled, so a request that would disable both returns 400. Second, an explicit `null` returns 400, whether it is given for the whole object, for `header` or for `body`. To leave something unspecified, omit the object or the field.